**Q: My users are tired of approving the same kind of tool call over and over. I was about to hand-build permission rules. Does the Claude Agent SDK offer something ready-made?**

It does. The third argument of the `canUseTool` permission callback (`options` in TypeScript, `context` in Python's `can_use_tool`) can carry `suggestions`, an array of ready-made `PermissionUpdate` entries, which are proposed permission rules that avoid re-prompting. When the user says not to ask again, echo one back in the allow result through `updatedPermissions` (TypeScript) or `updated_permissions` (Python), and it is applied. Matching calls then skip the prompt.

Two cautions apply. In TypeScript, skip the always-allow choice for a request whose options carry `suppressAlwaysAllowRule: true` (Agent SDK v0.3.268 or later). In Python, the pattern built on `context.suggestions` requires `claude-agent-sdk` 0.1.80 or later.